**Exercise: Predict the Outcome of an Agent Edit in Terraform**

*Setup.* A team manages a Claude Managed Agents agent with the Anthropic Terraform provider (beta). The agent's tools run in an environment with limited networking and no `allowed_hosts`.

```hcl
resource "anthropic_beta_agent" "assistant" {
  name = "quickstart-assistant"

  model = {
    id = "claude-opus-5-6"
  }

  system = "You are a concise, careful assistant."

  tools = [
    {
      agent_toolset_20260401 = {
        configs = [
          { web_search = { enabled = false } },
          { web_fetch = { enabled = false } },
        ]
      }
    },
  ]
}
```

*Questions.*
1. Which three things does this resource bundle, and where are single tools switched off?
2. Someone rewrites `system` and applies. What happens on the server?
3. Someone wants web search turned on but leaves the environment alone. What would the tool return?
4. What should `terraform plan` report immediately after a successful apply?

*Answers.*
1. It bundles a model (`claude-opus-5-6`), a system prompt and tools. The built-in toolset appears under the key `agent_toolset_20260401`, and entries in its `configs` list disable tools one at a time.
2. A new server-side version of the agent is published, as it is for every change. The resource exports `version`, which is available for pinning.
3. It would return no search results. The environment's limited networking applies to web search and to web fetch, and without `allowed_hosts` neither brings back anything.
4. It should report `No changes`. A plan that proposes changes nobody made should be reported as a bug in the GitHub issues of `anthropics/terraform-provider-anthropic`.